**I tend to pause and think mid-sentence. Will Claude jump in and talk over me? And what do I do if it does?**

In hands-free mode, the default setting of Claude's voice mode (beta, all plans) in which Claude listens continuously, Claude is designed to handle natural pauses without cutting you off. You can speak at your own pace and don't have to rush.

An interruption can still happen. When it does, just start speaking again, and Claude will stop and listen. Hands-free mode performs best in quiet environments, so if background noise is the problem, switch to push-to-talk mode, where you hold a button while you speak.